Once the application has run a tool, Claude still needs the outcome. The fix is a follow-up request that repeats the user's text (`user_message`), replays the content of Claude's first reply (`message`) as the assistant turn, and adds a `user` turn with the result. That turn points to the tool call (`tool_use`) by its id and holds the Pydantic result object (`save_note_response`) as a string. The Claude Cookbook's April 12, 2024 Pydantic recipe does this in Python with a `tool_result` block, resending `tools`.

```python
messages = [
    {"role": "user", "content": user_message},
    {"role": "assistant", "content": message.content},
    {
        "role": "user",
        "content": [
            {
                "type": "tool_result",
                "tool_use_id": tool_use.id,
                "content": str(save_note_response),
            }
        ],
    },
]
response = client.messages.create(
    model="claude-opus-5-5", max_tokens=4096, messages=messages, tools=tools
)
```